While a stage manager decides whether to let an agent change a lighting cue, the whole theatre-control script freezes. The developer's approval step calls Python's `input()` directly, inside an async program that also hosts the session tool runner of Claude Managed Agents. That runner executes allowed custom tool calls beside the developer's event loop, and the rule for this setup in the Python SDK is that neither `approve()` nor an async tool may block. Blocking work is handed to `asyncio.to_thread`:

```python
import asyncio
from anthropic import beta_async_tool

async def approve(event) -> bool:
    answer = await asyncio.to_thread(input, "Allow this call? ")
    return answer == "y"

@beta_async_tool
async def set_cue(cue: str) -> str:
    return await asyncio.to_thread(send_to_console, cue)
```

`send_to_console` stands for the theatre's own synchronous function. Both the prompt and the hardware call now wait in a thread.